**Code review question: my client watches the coordinator plus three workers live, feeds every delta into one string, and has no exit condition. What should change?**

Two things should change. With Claude Managed Agents (beta) live previews, which you enable through `event_deltas[]`, run one accumulator per connection. An accumulator is the buffer that assembles deltas into text. Previews are thread-scoped, so your setup means four connections (the session-level stream for the coordinator and one thread stream per worker) and therefore four accumulators.

Next, give each thread stream's read loop an exit: leave it when `session.thread_status_idle` arrives. Check that event's `stop_reason` on the way out, because the thread may be awaiting input or may have paused at the session's shared budget with `budget_reached`.